Core Maintainer group sponsorship lets the Core Maintainers of the Model Context Protocol (MCP) sponsor a proposal, or SEP, themselves under SEP-3398 (accepted 2026-10-14). They agree to sponsor it and designate one Core Maintainer to represent the group. That representative records the sponsorship decision, consults the relevant Working Groups, and submits the ready SEP to the SEP review queue. Separate Working Group approval is not required on this path.